Omar, a platform administrator, is asked to document every tool a new integration will add to Claude before his team starts using it. The integration is Mend AppSec MCP, which brings Mend.io application security intelligence into Claude, and he needs the exact tool names for his internal wiki.

The Claude marketplace listing for Mend AppSec MCP gives a Tools list. Among its entries are these nine:

```
mend-code-security-assistant
mend-dependencies-assistant
mend-findings
mend-get-finding-details
mend-get-mcp-rules
mend-get-projects-tree
search_docs
mend-cli
mend-suppress
```

When Omar copies them, he should note that `search_docs` uses an underscore and lacks the `mend-` prefix that the other eight carry. The same list also contains a group of five tools whose names begin with `mend-custom-sast-protocol-`, bringing the listing's total to fourteen.